**Who the preserved-thinking check leaves alone**

The preserved-thinking check has no effect on a Claude API integration that alters nothing it has already sent. On models with the feature, such as Claude Mythos 5.2 or Sonnet 5.5, the API recomputes each `thinking` block's record from the system prompt, tools and prior messages in the request; unchanged content yields a match. The condition includes indirect changes, so a re-rendered system prompt or a lossy conversion through the app's own message types counts as altering what was sent.